**Q: We set Claude to mention-only in our Slack group DM. Does it now ignore everything untagged, even in threads? And is the setting permanent?**

No on both counts. After a group DM (a Slack direct message among several people) is set to mention-only, Claude Tag still answers a mention. It also still reads replies in a thread that started with an `@Claude` mention.

To have Claude reply without a mention again, mention it and ask:

```text
@Claude go back to replying here without a mention.
```

Claude posts a new card, and you select **Confirm** on that card. Selecting **Confirm** on Claude's card requires a connected Claude account in your organization, and a Slack guest can't do it.